Response chaining is how cache diagnostics on the Claude API knows which two requests to compare when it looks for the cause of a prompt cache miss. The opening request opts in with a null reference, since no earlier response exists:

```json
"diagnostics": {"previous_message_id": null}
```

From the second request onward, `previous_message_id` holds the `id` of the response that came immediately before. In a three-turn conversation, turn 2 names the response to turn 1, and turn 3 names the response to turn 2.